**I mocked up a signup flow in Lovable and my teammate has a Figma prototype of the same thing. Neither is shipped yet. Does the TheySaid plugin for Claude only work on production websites?**

No, it covers more than production sites. The TheySaid plugin in the Claude marketplace launches AI usability tests against three kinds of target: live URLs, Figma prototypes, and designs built in tools like v0, Bolt and Lovable. Your Lovable mockup falls under the third kind and your teammate's Figma prototype under the second, so both are targets the plugin is described as supporting. Once the signup flow ships, its live URL can be tested too.